The policy-starter skill in Anthropic's ai-governance-legal plugin (claude-for-legal repository on GitHub) tells Claude not to produce a finished-looking AI usage policy. The header, the reviewer note and the `[review]` flags throughout signal that the document is a draft, and Claude is told not to soften them. It is also told not to promise legal sufficiency, because the draft is a starting point for attorney review and not a tested policy.